**Staring at an empty "rules" section for our Claude help desk bot and drawing a blank. Where do people get these from?**

Look at what your company has already written. A Claude customer support prompt should include important instructions that spell out dos and don'ts for how Claude interacts with customers, and two possible places to draw them from are your brand guardrails and your support policies. Go through both, pull out anything that governs what a representative may or may not say, and turn each point into a short instruction. Anthropic's Python car insurance example keeps its rules in one string constant as five numbered lines, covering which products to discuss, how to handle unoffered ones, speculation about company plans, unauthorized promises and competitors. Your list will reflect your own policies.